**I've been assuming the Speeda connector for Claude only offers Speeda's own analysis, not the original filings companies publish. Is that right?**

No, it covers both. According to the Speeda listing in Claude's marketplace, the connector gives access to primary disclosures, with securities reports and timely disclosures named as examples. Alongside those original documents, the listing describes standardized company financials, industry and trend reports written by analysts, and expert insights. So a user can reach the companies' own disclosures as well as analyst-written research and standardized figures. The listing also says that new data and features are added continuously.